Yesterday a developer ran a setup script that configured an AI assistant for a marina's berth-booking desk. He closed the terminal without noting the output. Today he is writing the code that starts conversations and wonders whether the assistant is gone.

In Claude Managed Agents, agents are persistent: one is created once and then referenced by ID. The ID returned by `client.beta.agents.create` in the Ruby SDK is therefore worth storing, because every later `client.beta.sessions.create` call points at the agent with it. His setup script should save `agent.id` somewhere the app can read, such as configuration or an environment variable of his own naming. Each session, meaning each run of the agent, then passes it along:

```ruby
session = client.beta.sessions.create(
  agent: ENV.fetch("MARINA_AGENT_ID"),
  environment_id: ENV.fetch("MARINA_ENVIRONMENT_ID"),
  async_tools: {type: "enabled"},
  title: "Berth enquiry"
)
```